Before letting his team try an AI assistant on their hosting, Farouk, an engineering lead at a ticketing startup, had two worries. Could it wreck something without asking? Could it reach projects that the person using it has no rights to?

The Claude marketplace listing for the Railway connector addresses both. Destructive actions are gated behind explicit confirmation, so a user has to confirm before one of them proceeds. Scope follows the account: everything Claude does through the connector is limited to the projects and workspaces that the user's Railway account can access. For Farouk, this means a developer whose Railway account cannot access a given project cannot reach it through Claude either. The listing states both limits in a single sentence: "Destructive actions are gated behind explicit confirmation, and everything is scoped to the projects and workspaces your Railway account can access."